**`rubric.text.content`**

`items.initial_events.user_define_outcome.rubric.text.content` is a read-only String in the `anthropic_beta_deployments` data source of the Anthropic Terraform provider. It holds the content of the rubric, the instructions for how to grade the outcome, when that rubric is given as text. The content may be plain text or markdown, and the grader treats it as freeform text.

```text
items.initial_events.user_define_outcome.rubric.text.content  (String)
```